**`showTurnDuration` in Claude Code**

`showTurnDuration` is a setting that Claude Code 2.1.7 added on January 14, 2026, to hide turn duration messages. An example of such a message is "Cooked for 1m 6s". Permission prompts also changed in that release, which added the ability to provide feedback when accepting one.